**Q: Which beta flag for message threads on the Claude API? And do I pass it once or every time?**

The flag is `message-threads-2026-08-12`. Message threads keep a conversation on the server so later calls don't resend it. The Claude Cookbook's latency optimization notebook, written in Python with the `anthropic` package (2.2.0 or later), passes the flag through the `betas` argument on every threaded Messages request: the call that creates the thread, each call that continues it, and any resend that starts a new thread after an old one is lost.

```python
THREADS = "message-threads-2026-08-12"
m, marks = timed_stream(betas=[THREADS], **request)
```

Here `timed_stream` is the notebook's own helper, which streams a request and records its timings.